**Surely a legal summary should sound as lawyerly as possible, and it's fine if it leans toward our side's argument? Setting up review guidelines for Claude's output.**

Both assumptions conflict with the suggested success criteria for Claude's legal summarization. Readability means the text is clear and easy to understand. It depends on the audience: if the readers are not legal experts, the summary should not include legal jargon that could confuse them. The criterion called bias and fairness means the summary presents an unbiased and fair depiction of the legal arguments and positions. A summary tilted toward your side would fall short on it. Have your guidelines state who the audience is, and have reviewers check that each position is depicted fairly.